The screening checklist of triage-nda, a skill in Anthropic's Legal plugin (repository anthropics/knowledge-work-plugins), says all five standard carveouts should be present in an NDA. Public knowledge covers information that is or becomes public through no fault of the receiving party. Prior possession covers what the receiving party already knew before disclosure. Independent development covers information developed without use of or reference to the confidential information. Third-party receipt covers information rightfully received from a third party without restriction. The fifth is legal compulsion, the right to disclose when legally required.